A support team lead, who prefers clicking to scripting, wants to see an agent use a tool on the team's private server. The tunnel is Active and the sample server is running.

The `/create-docker-mcp-tunnel` command in the mcp-tunnels plugin gives the path through Managed Agents in the Claude Console:

1. Go to **Managed Agents → Sessions** and start a new session.
2. In the agent picker, choose **Create new agent**.
3. Click **+ MCP Server** and select the tunnel.
4. Set **Subdomain** to the route, which is `echo` for the sample server.
5. Set **Path** to `mcp`.

The path is `mcp` because a FastMCP server using the `streamable-http` transport serves at `/mcp`. To test it, she asks, "Use the hello tool to greet tunnel." The expected outcome is a tool call and its result.